Getting your local Claude Code hooks and settings into a Claude Desktop SSH session is manual work, because Desktop leaves them on your computer. On the remote machine, add the hooks and settings, copy the scripts that the hooks run, and change each hook's script path to match. A new session comes after that. The file involved has the same path on both machines: `~/.claude/settings.json`.